A product manager at a logistics startup, Kwame, has started prototyping dashboards with AI. He can't tell it precisely what layout he wants, his feedback on its designs is vague, and he never knows when to stop polishing.

Those three struggles match the three goals of "Discernment for user experience", Lesson 7 of Claude Academy's course "AI Fluency for Builders". After the 15-minute lesson, a builder should be able to:

- apply hierarchy, user flows, accessibility and feedback patterns when specifying what AI should build;
- critique AI-generated designs with feedback specific enough to act on;
- make intentional tradeoff decisions between speed, polish and user needs.

Kwame can use the first skill before he asks for a dashboard, the second when he reviews it, and the third when deciding what to ship.